**Q: I'm new to this. Where in the Console do I change how big the prompt content on a Claude API trace span can be?**

You do it while adding a destination, which is the place that the Claude API sends its OpenTelemetry traces to. There are two steps:

1. Set **Span content** to **Full content**, the mode in which spans include model prompts and responses.
2. In the **Traces** section, look under **Advanced** and set **Maximum content size in MB**.

The default limit is 0.75 MB of content per span, and if you choose a partner platform as the **Provider**, the Console sets a limit that the platform accepts. Spans emitted by the Anthropic SDK have a corresponding SDK setting, `traces.max_content_bytes`.